**Q: Command to launch the Claude Academy MCP chatbot? And is UV mandatory?**

UV is recommended but optional. From the project directory of the Model Context Protocol (MCP) chatbot in "Building with the Claude API", use one of these commands:

```bash
# If using UV (recommended)
uv run main.py

# If using standard Python
python main.py
```

A chat prompt appears when the application starts successfully. Before launching, add your Anthropic API key to the `.env` file and install the dependencies with UV or pip. Once the prompt is up, ask something you can check on sight, such as "what's 1+1?", and confirm that the answer is 2.